A finished practice profile for the privacy-legal plugin may still sit at the old cache location, `~/.claude/plugins/cache/claude-for-legal/privacy-legal/*/CLAUDE.md`. Two conditions bring it forward: the file is populated, with no `[PLACEHOLDER]` markers left in it, and no CLAUDE.md exists at `~/.claude/plugins/config/claude-for-legal/privacy-legal/CLAUDE.md`. When both hold, Claude is instructed to copy the file to that config path and show the user what moved. Anthropic's claude-for-legal repository defines this as the migration step of the cold-start-interview skill.